**The `nbf` claim in agent tokens**

The `nbf` claim is new in agent tokens after an upgrade of self-hosted Claude Managed Agents from 0.17.0 or earlier. The new release sets it to 15 seconds before `iat`. A service that verifies agent tokens and limits their lifetime should measure that lifetime from `iat`. Because the old release doesn't send `nbf`, don't make it required while you might still roll back.